**Sending an end customer to the Verification Portal (Claude API beta)**

Two Claude API beta calls produce a link that takes a registered end customer to the Verification Portal, and each one is addressed by the customer's `user_profile_id`. For a link to the portal from Claude Platform on AWS, the path ends in the singular `enrollment_url`:

```
POST /v1/user_profiles/{user_profile_id}/enrollment_url
```

That call is Create Enrollment URL. The second path ends in the plural `action_urls` and belongs to Create Action URL:

```
POST /v1/user_profiles/{user_profile_id}/action_urls
```